**Three credentials in self-hosted Claude Managed Agents**

Self-hosted Claude Managed Agents is the option in which you run both the Managed Agents service and the sandboxes on your own infrastructure. A deployment contains a server (`cma-server`), which serves the API and runs the agent loop, and workers, which take work from the server and run the agent's shell and file tools. Your applications call the server, and the server calls an inference provider whenever the agent needs the model. Three separate credentials secure these connections, and each has its own holders and its own purpose.

The first is the server API key. Your applications carry it, as do the `ant` CLI and the admin CLI, `cma-server-admin`. It authenticates requests made to your server. Setup generates this key, and it takes the part that a Claude API key has when you use the hosted service that Anthropic runs.

The second is the inference credential. It belongs to the server, which presents it when making model calls to the inference provider. Neither applications nor workers need it.

The third is the environment key, which goes to the workers that poll the server for work. Its reach is one environment: the key authenticates that environment's work queue and the sessions of that environment.

One way to keep them apart is to follow the direction of each request. A request from an application or a CLI into the server uses the server API key. A model call leaving the server uses the inference credential. A worker polling for work uses its environment key.